Gabriel edits a developer newsletter and is writing about community efforts to arrange long lists of Model Context Protocol (MCP) tools more sensibly. He wants to credit the right people with the right roles and affiliations.

The relevant body is the MCP Progressive Disclosure Working Group, which explores organizing MCP primitives (Tools, Resources, Prompts, Tasks) beyond flat lists. Its leadership for the initial term consists of four people:

- Tapan Chugh of the University of Washington, facilitator (GitHub: @chughtapan).
- Sam Morrow of GitHub, facilitator (GitHub: @SamMorrowDrums).
- Cliff Hall of Futurescale, maintainer (GitHub: @cliffhall).
- Kurtis Van Gent of Google, core maintainer (GitHub: @kurtisvg).

Gabriel can accurately write that the group started with two facilitators, one maintainer and one core maintainer, and he should describe these as initial-term roles.